The `page` query parameter selects the next batch of results from `GET /v1/compliance/apps/sessions/remote`, the Claude Enterprise Compliance API's remote session list. Its value is the `next_page` token from the previous response, and the loop ends when `next_page` is `null`. Each `data` array holds at most `limit` sessions (default 100, maximum 500), newest first under the default `order_by=created_at`.

```bash
curl --fail-with-body -sS -G \
  "https://api.anthropic.com/v1/compliance/apps/sessions/remote" \
  -H "x-api-key: $ANTHROPIC_COMPLIANCE_ACCESS_KEY" \
  -H "anthropic-version: 2026-10-21" \
  --data-urlencode "page=page_AAEfMk93cXpYdGxrZXk"
```